**Actionable feedback on Agent Skill outputs**

Actionable feedback is the kind of comment a human reviewer should leave on each test case when evaluating an Agent Skill. It states a specific problem in the output. "The chart is missing axis labels" is actionable; "looks bad" is not. These comments also set priorities for the iteration step, when the skill is revised: focus improvements on the test cases where the reviewer had specific complaints. Cases left with empty feedback looked fine and passed review.